To record which subject and which standard a tiered English language arts lesson addresses, Anthropic's `k12-lesson-differentiation` skill (GitHub repository anthropics/k12-teacher-skills) fills in keys under `shared` in its `differentiation.json` file. The CCSS-ELA standard, from the Common Core standards for English language arts, is copied word for word rather than paraphrased, and it goes into `shared.standard_code` and `shared.standard_text`. The subject label for these lessons is the value `"ELA"`, stored in `shared.subject`.